**Question:** I'm writing the on-call runbook for our platform's Enterprise Frontier Safeguards (EFS) monitoring. What should the engineer do for `rejected`, and what for `inactive`?

**Answer:** The two values appear in different places and call for different responses.

- **`rejected`:** If `programs.efs.status` on the customer's user profile (`Programs.Efs.Status` in C# and Go) is `rejected`, move that customer's traffic off EFS.
- **`inactive`:** If an EFS feature you rely on is `inactive` and your team didn't remove the customer's eligibility mark, ask your Anthropic account team.

Add one exception to the runbook. For a customer who gets zero data retention (ZDR) instead of EFS, neither of these responses applies; follow the rules for stopping ZDR in their place.